A connection that drops in the middle of a streamed tool-using conversation with Claude need not discard the work already done. In the TypeScript SDK, a consumed beta tool runner cannot be iterated again, so the retry constructs another one. API errors are rethrown rather than retried, and a limit on back-to-back failures stops endless looping. The new runner takes the conversation so far, without the failed turn, so finished tool calls are not repeated. That state comes from `runner.params`.

```typescript
// in the catch block around the for await loop; attempt counts consecutive failures
if (err instanceof Anthropic.APIError || attempt >= 2) throw err;
runner = client.beta.messages.toolRunner({ ...runner.params });
```